**Connecting Claude Tag to Google with a key file**

A DevOps engineer holds a service account's JSON key from Google Cloud Console and wants Claude to use that identity in team channels. She opens **Organization settings > Claude Tag > Claude's connectors**, clicks **Add**, selects **Custom connector**, and fills in:

- **Name**: for example `Google Workspace`
- **Credential type**: **GCP access token (with Service Account Key)**
- **GCP service account key (JSON)**: the key file
- **Allowed websites**: `*.googleapis.com`

She then clicks **Connect**. A service's first credential is on in every workspace and channel once saved.

The wildcard also covers Cloud Storage, so signed URLs and downloads of large Go modules can fail in channels where the connector is on. Her team builds in Go and doesn't need Cloud Storage through this connector, so she lists the specific Google API hosts instead. Workspace data also requires domain-wide delegation.